A candidate replacement for a cinema chain's prompt filter is running at a new address. The developer would like to try it from Anthropic's side before saving anything.

**Test connection** suits this. It belongs to the endpoint dialog box of Inference hooks, the Claude Enterprise feature that holds prompts and tool calls for an AI security server's verdict. Claude sends a synthetic prompt to the URL and headers typed in the form at that moment, not the saved ones, so she enters the candidate URL and re-enters any stored header values first.

A successful result says whether the server answered allow or deny, which reveals a server that denies everything by default before it is enforcing. It also gives the round-trip time Anthropic measured for that one request, made on a new connection with the handshake included.